**My Managed Agents session goes idle, I immediately list its files, and the array is empty. Did the agent fail to write its output?**

Not necessarily. In Claude Managed Agents there is a brief indexing lag, about 1-3 seconds, between the `session.status_idle` event and output files showing up in `files.list`. If the list is empty, retry once or twice. With the TypeScript SDK's beta Files API, that can look like this:

```typescript
import { setTimeout as sleep } from "node:timers/promises";

const listFiles = () =>
  client.beta.files.list({
    scope_id: session.id,
    betas: ["managed-agents-2026-04-01"],
  });

let files = await listFiles();
for (let i = 0; i < 2 && files.data.length === 0; i++) {
  await sleep(2000);
  files = await listFiles();
}
```

The two-second pause is an example value within that lag window. Outputs are the files the agent wrote to `/mnt/session/outputs/`.